**Q: I'm scripting around the Claude Code CLI. What happens if I hand `claude --resume` an ID that doesn't exist? Can my script detect it?**

Yes, through the exit code. When no saved transcript matches the ID passed to `claude --resume <session-id>`, Claude Code prints this message and exits with code 1:

```text
No conversation found with session ID: <session-id>
```

Common causes are a mistyped ID, a transcript removed after the retention period (30 days by default), a session that ran on a different machine, and two copied transcripts carrying the same ID. Other resume failures, such as the Windows EBADF transcript read error, also exit with code 1, so read the message text to tell them apart.